"How bad is it?" a production supervisor asks before the morning meeting, after hearing that two system exports did not line up. A single total would not tell him what to do next. The mismatch-classes reference of the data-consolidate skill, part of Anthropic's Claude for Manufacturing plugin, states the rule this way: "A count on its own is not a finding." A mismatch is a row that finds no partner when two datasets are joined on a key. In the reference's example, "312 mismatches" tells a plant person nothing they can act on, while "298 of them are one export covering three days the other does not" tells them to re-run tomorrow. The skill reports each of its eight mismatch classes separately, with counts and example rows.